Group names load fine in the directory page that a veterinary clinic network's developer is building on Claude Enterprise, along with roles and each clinic organization's settings. The column meant to show who belongs to each group is the part that will not work.

The cause is a boundary between two scopes in Claude's Compliance API. The developer's Compliance Access Key has `read:compliance_org_data`, which covers organization metadata (names, types, roles and groups) and the effective settings in force for organizations under the parent organization. User listings and group membership fall outside it and require `read:compliance_user_data`.

Since scopes are fixed when a key is created, showing members means creating a new key with both scopes and then deleting the old one. The added scope also opens every chat, file, project and session transcript in the organizations covered, so a page without member names should stay on `read:compliance_org_data` alone.